**Q: My MCP server already uses OAuth sign-in, so I know exactly who's calling. Doesn't that make passing record IDs between tools unnecessary?**

It doesn't. OAuth sign-in tells your MCP (Model Context Protocol) server which person is using Claude, but it says nothing about which of that person's records they mean. If Ana is planning two events and asks to add a room, her identity matches both events. A customer with several unfinished photo print orders raises the same problem.

Whenever one person can have several records, you still need a handle: a unique ID that the creating tool returns to Claude and that later tools take as an input. OAuth identifies the person, and the handle identifies the record. Without the handle, your server has to guess which record the request is about.